Reading a list of organization webhook endpoints that spans several pages takes repeated calls to the Claude API's beta `GET /v1/organizations/webhooks`, each with `anthropic-beta: webhooks-2026-10-07`. When a response has `has_more` set to `true`, further endpoints come after that page in list order. Copy the response's `last_id`, the final ID in `data`, into the `after_id` query parameter of the next request to get the page that directly follows. In this example `$CURSOR` is the copied value:

```bash
curl "https://api.anthropic.com/v1/organizations/webhooks?after_id=$CURSOR" \
    -H 'anthropic-beta: webhooks-2026-10-07' \
    -H "Authorization: Bearer $ANTHROPIC_API_KEY"
```